A data analyst at a streaming service, Oleksandr, gets an alert that playback starts are below the expected range. An hour later the alert clears on its own. He is unsure whether either event means what it seems to.

The monitor is an anomaly monitor, which compares a metric with a band of expected values drawn from a lookback period. The `incident-investigate` checklist in Anthropic's claude-tag-oncall plugin says such monitors have their own failure modes.

"Below the band" is not "near zero", so the level should be compared with the same hour on previous same-weekdays. A burst inside the lookback inflates the band, and normal traffic then reads low. A long dip drags the band down, so "recovered" may only mean that the detector adapted. Oleksandr's alert could have fired on ordinary traffic, or cleared while the dip continued.